Who is going to shape and steer a path to the responsible use of AI? That is the question the president of Cox Communications, Mark Greatrex, says he puts to any set of possible large language model partners, whose values he has grown much more discerning about. He described Cox as a family-owned business focused on doing good and said he leans toward partners where he sees values alignment. In his assessment, the company that comes to the fore is Anthropic.